Anthropic's Small Business plugin lists the flows that are currently scoped to US rules in its currency and locale rule:

- `tax-season-organizer` and `/tax-prep`: US federal estimates and 1099s
- `grant-rfp-writer`: its opportunity sources, which are US federal and state portals
- `hiring-screener`: its onboarding paperwork list, made up of US forms
- `job-post-builder`: its offer letter, which uses US employment terms and already carries a jurisdiction disclaimer

These flows check the business's `Country` field before running their US path.